"Where did this number come from?" is the most common comment left by agronomists reviewing the crop briefings in a farm advisory tool. The tool produces each briefing by passing several field trial reports to the Claude API. Reviewers currently search every report themselves to trace a single yield figure.

The developer can make the response auditable by having Claude cite quotes and sources for each of its claims. Verifying with citations is a basic technique for reducing hallucinations, which are statements that are factually incorrect or inconsistent with the given context.

```text
<documents>
{{DOCUMENTS}}
</documents>

Write a briefing on these trials. For each claim, cite a direct quote and name the report it comes from.
```

A reviewer can then compare a claim with its quote and open the named report. Citations reduce hallucinations without fully eliminating them, so critical figures should always be validated.